A wholesale bakery's order-sheet normalizer is being set up by a contractor who finds two different sets of steps in a handover note and can't tell which one applies.

One observation settles it: did the Claude Console ask about end users? On Claude Platform, the Console might put that question when a workspace is created with Enterprise Frontier Safeguards (EFS) on, or when EFS is turned on for the workspace. For an application with no approved user profile, the branches are:

- **The Console asked.** A **No** answer with EFS selected creates or selects the profile, which then awaits Anthropic's approval.
- **The Console didn't ask, or EFS was turned on with the Admin API.** Create an `application` user profile and request EFS approval.

Both branches belong to the whole-application path, for companies that hold the key and bucket and answer No about end users.